**Choosing a fallback when retrying isn't attractive**

A grant-writing assistant gets no summary when its message thread (beta `message-threads-2026-08-12`) reaches the trigger for threshold compaction (beta `compact-2026-01-12`): the `compaction` block's `content` is `null`. The developer would rather not resend the same request.

The Claude API leaves two other routes. One is to send the full conversation without `thread`; that request accepts `instructions`, which the thread form of the `compact_20260112` edit doesn't allow. The other is to write the summary yourself.

Async tools narrow the choice. The assistant's funder-database search may still be running, shown by a latest `tool_result` with `status: "running"`. A thread started from a self-written summary doesn't contain that call, so its later results have nothing to answer, and that route is out. With a running call and `stop_reason` `"refusal"`, send the full conversation without `thread`.